After reading his application page, a developer at a coffee roaster drafts a reply to the vendor of its Claude-based sales-call coach: "The terms are closed to us, so nothing can proceed." The page in Anthropic's Verification Portal shows **You're approved** with **Set up organizations**.

One thing may still proceed. That status means the terms for Enterprise Frontier Safeguards (EFS), a beta program, aren't open to the company, and **Contact support** is the route for EFS. The data retention exemption has no terms to accept. It lets Covered Models, the models that require data retention, run under the vendor's Legacy zero data retention (Legacy ZDR), and the roaster can still get it where Legacy ZDR applies. The vendor must have Legacy ZDR and must have completed its own steps with Anthropic.

His reply should report the approval and ask when the vendor moves the requests.